# Design note: automated checks that keep the Claude Code main session small

**Goal.** Add linting, logging, type feedback, and periodic audits to a Claude Code setup while adding little to the main conversation's context.

**Linting and logging use hooks.** A hook is a script, HTTP request, MCP tool call, prompt, or subagent that Claude Code runs when a lifecycle event occurs. Those events include tool execution, session boundaries, prompt submission, permission requests, and compaction. Hooks execute outside the main conversation and load nothing by default, which makes them ideal for side effects that need not influence Claude. One exception matters: when a hook returns output that is added to the conversation as messages, its cost is no longer zero. Our logging hook returns nothing. The `PostToolUse` lint hook sends its errors to Claude, and we accept that cost.

**Type feedback uses code intelligence.** This feature links Claude to a language server. After every file edit it loads type errors and warnings, and when Claude looks up a symbol it supplies definition, reference, and type information on demand. Context cost is low, and net use can go down because lookups often stand in for broad file reads. Each language requires a code intelligence plugin, and the LSP tool is inactive until one is installed.

**Audits use subagents.** A subagent works in context isolated from the main session. A performance or style audit does not need the full conversation, so running it in a subagent prevents it from bloating the main session.

| Need | Feature | Cost to the main session |
| - | - | - |
| Lint, log | Hook | Zero unless output is returned as messages |
| Type errors, symbols | Code intelligence | Low |
| Audit | Subagent | Isolated |